To keep three clients apart, a freelance translator keeps a spreadsheet of links to the Claude chats, artifacts, and projects for each one. Updating it has become a chore.

Sections replace the spreadsheet. In the new look for Claude on the web and Claude Desktop, sections are sidebar groups under headings that the user chooses, and they can hold chats, artifacts, projects, and apps. With a section for each client, he adds an item in either of two ways: he drags it into the section, or he clicks the three-dot menu "···" on the item and selects "Move to section."

The new look is in beta and rolling out gradually on Free, Pro, Max, and Ultra plans. If he switches back to the old look, sections are hidden on some plans until he returns.